# Worked example: three failed messages to an MCP server

A developer is testing a hand-written client against a Model Context Protocol (MCP) server that implements specification version 2026-07-28. The server did not advertise the `prompts` capability. Three attempts fail with three different JSON-RPC codes.

**Attempt 1: truncated text.** The client cuts the message short:

```
{"jsonrpc": "2.0", "id": 1, "meth
```

This is not valid JSON, so the server cannot parse it. The result is `ParseError`:

```json
{"code": -32700, "message": "Parse error: Invalid JSON"}
```

**Attempt 2: valid JSON with a field missing.**

```json
{"jsonrpc": "2.0", "id": 1}
```

The text parses, but `method` is absent, so the message does not meet the JSON-RPC 2.0 requirements for a request object. That calls for `InvalidRequestError`, code -32600. Leaving out `jsonrpc`, or giving either field an invalid type, falls under the same error.

**Attempt 3: a well-formed call to `prompts/list`.** Because this server never advertised `prompts`, it replies with `MethodNotFoundError`:

```json
{
  "code": -32601,
  "message": "Prompts not supported",
  "data": {"reason": "Server does not support the prompts capability"}
}
```

**Reading the objects.** The first error object has no `data`, while the third has a `reason` inside it, and both are valid. `ParseError`, `InvalidRequestError` and `MethodNotFoundError` each extend `Error`: the `code` is fixed per type, `message` must be present and SHOULD be one concise sentence, and `data` is optional. Its contents are up to the sender, who might supply detailed error information or nested errors, so `reason` is this sender's choice and not a fixed schema field.